For a podcast hosting service, an engineer wants Claude to script many calls to a download statistics tool and report only the totals. The request so far lists just that custom tool, so there is nowhere for a script to run.

What the engineer wants is programmatic tool calling, in which Claude calls the developer's tools from code running in a sandboxed container. It depends on the code execution tool, and the tool version has to be `code_execution_20260120` or later. The entry goes into the request's `tools` list on the Claude API:

```python
{"type": "code_execution_20260120", "name": "code_execution"}
```

The statistics tool also needs `"allowed_callers": ["code_execution_20260120"]` in its definition. The right version alone does not guarantee support: Claude Haiku 4.5 accepts `code_execution_20260120` and later versions but cannot do programmatic tool calling, while `claude-sonnet-5-6` can.